**Spell check in Claude Code stopped underlining anything. What could cause that?**

Claude Code has no word list of its own. It runs an external checker (aspell, hunspell, or ispell) on the text in the prompt input, and it underlines nothing when it can't keep that program running. Three situations lead there. First, no checker is installed, or the program you named in the `checker` field of your `spellcheck` setting is missing. Second, the checker fails twice in a row. Third, the checker takes more than 15 seconds to answer on three occasions. Spell checking is also off by default, so confirm that `enabled` is `true` before you look for these causes.